**How hard is it to guess a Claude apps gateway sign-in code?**

An attacker trying to guess an active sign-in code for Claude apps gateway faces roughly 2.56×10¹⁰ possibilities and has only 10 minutes before the target stops being valid. The figure is 20⁸: eight positions, each filled from an alphabet of 20 characters. This brute-force resistance belongs to the value that developers enter on the gateway's verification page at `/device` while connecting Claude Code. In the device-grant flow, that value is called the `user_code`.